**The fee and gain/loss layer in tres-erp-rule-suggestions**

In tres-erp-rule-suggestions, a TRES Finance plugin skill for building ERP accounting rules, the fee and gain/loss layer is conditioned according to cost basis mode. Under `by_asset` mode (inventory by asset class), these rules can be global with no conditions, per-asset, or per-wallet-group, depending on the chart of accounts structure, and Claude is told to ask the user. Under `by_wallet` mode (inventory by wallet), they are typically per-wallet:

```
wallet=0x... → fee_account, gain_account, loss_account
```